On Claude Enterprise plans, most members talk only to Fin, Anthropic's AI support bot, and depend on someone else to escalate an issue to a human. Admins and Owners retain human support access by default. A Primary Owner or Owner who wants another member to reach specialists directly does not need to grant that member an Owner role. Naming the member a designated support contact gives them the choice to wait for a human during a Fin chat, and lets them, like Primary Owners and Owners, escalate on a colleague's behalf.